**Q: My `gen.py` builds agent definitions and occasionally crashes. How do I connect it to `ant` so a crash never triggers an API call?**

Store the output in a variable, chain with `&&`, and hand the variable over as a here-string (`<<<`, available in bash and zsh):

```sh
body=$(python3 gen.py) && ant beta:agents create <<<"$body"
```

The `&&` keeps Anthropic's `ant` CLI from running when the generator fails. Capturing first also means the body is ready at startup, which matters because `ant` checks stdin once and waits no more than 10 ms.

One exception applies. A here-string can put the body in a temp file, so when a required field holds a secret, such as `auth` on `beta:vaults:credentials create`, use `printf '%s' "$body" | ant ...`. Both `beta:` commands belong to Managed Agents, which is in beta.